**A teammate says setting `"status": "active"` on an API key is just a normal update that any admin key can do. True?**

Not by default. In a Claude Console organization, the Admin API offers two ways to enable an API key, and it treats both as sensitive actions because they change who has access:

```
POST /v1/organizations/api_keys/{api_key_id}/enable
```

```
POST /v1/organizations/api_keys/{api_key_id}
{"status": "active"}
```

The second form looks like an ordinary update, but it enables the key and falls under the same rule. Whichever route you pick, send it with an access token that has the `org:admin` scope. If an API key is sent and rejected, you get a 403 with `api_key_sensitive_actions_disabled` in `error.details.error_code`.